**Q: My understanding is that Zendesk accesses Claude through Amazon Bedrock because it was already on AWS. Correct?**

Yes. According to Anthropic's Zendesk case study, the decision about where Claude runs came down to security and data locality. Zendesk already runs its infrastructure on Amazon Web Services (AWS), so it serves Claude through Amazon Bedrock. It keeps model processing in the AWS hosting regions it already uses, which helps it meet customers' data-residency and governance requirements. Zendesk says the arrangement also means its customers don't have to approve or manage an additional cloud subprocessor.